**Turn-scoped note about who sees command output (beta)**

A turn-scoped system message, a `role: "system"` entry in `messages` with `clear_at: "next_user_message"`, can tell Claude Fable 5.1 that the user can't see a tool's output. The feature is in beta and requires the header `mid-conversation-system-clear-at-2026-08-21`. Send the note each time you return output that the UI hides. Without it, the model might run commands to "show" results that never appear.

```text
Only you see that command's output — the user's terminal shows at most a few lines of it. If the user needs to read any of it, put it in your reply.
```